# Simple Pattern or Conditions List: Two Ways to Match in Hookify

Rules for Anthropic's hookify plugin can describe what to match in two formats, both set out in the plugin's writing-hookify-rules skill.

| | Simple format | Advanced format |
|---|---|---|
| Frontmatter key | `pattern` | `conditions` |
| Number of checks | One | Multiple |
| What is examined | The command (bash) or `new_text` (file) | The `field` named in each condition |
| Matching method | Regex in Python syntax | The `operator` named in each condition |

The simple format needs one line for its match:

```yaml
event: bash
pattern: rm\s+-rf
```

The advanced format replaces that single `pattern` with a list. Every entry has a `field` (what to check), an `operator` (how to match) and a `pattern` (the pattern or string to match). All conditions must match for the rule to trigger.

Which fields are available depends on the event. Bash rules check `command`. File rules can check `file_path`, `new_text`, `old_text` or `content`. Prompt rules can check `user_prompt`.

Six operators exist:

- `regex_match` performs regex pattern matching.
- `contains` checks for a substring.
- `equals` requires an exact match.
- `not_contains` requires that the substring is not present.
- `starts_with` checks a prefix.
- `ends_with` checks a suffix.

A file rule that must look at the path shows the difference in practice. The simple `pattern` is matched against `new_text`, whereas a condition can name `file_path` directly:

```yaml
event: file
conditions:
  - field: file_path
    operator: regex_match
    pattern: \.tsx?$
```